**I turned sandboxing on in Claude Code, so I assume it always refuses to run if the sandbox fails to start. Right?**

That assumption isn't safe. Enabling the sandbox and requiring it are separate things. Claude Code 2.1.83 added a setting named `sandbox.failIfUnavailable` for exactly this case: when the sandbox is enabled but cannot start, the setting makes Claude Code exit with an error instead of running unsandboxed. If you want a sandbox startup failure to stop the program, `sandbox.failIfUnavailable` is the setting to use. It applies under that condition only, meaning the sandbox has been enabled and then fails to come up.